**Q: Is Claude Haiku 4.5 on `bedrock-runtime`, or did that endpoint never get it?**

It is there. Amazon Bedrock's `bedrock-runtime` endpoint is the one that provides the InvokeModel and Converse APIs, and Claude Haiku 4.5 is among the models it serves, in addition to the model's other platforms. The thing to watch is naming: requests on that endpoint identify the model with Bedrock-style model IDs, which look different from the ones used on the Claude API. For Claude Haiku 4.5, the `bedrock-runtime` ID is `global.anthropic.claude-haiku-4-5-20251001-v1:0`. Bear in mind that Haiku 4.5 is a legacy model. It remains available, but Anthropic suggests considering a migration to Claude Haiku 5.5, the current Haiku model.